A spend ceiling for a Claude Managed Agents session on Amazon Bedrock has to be set when the session is created, because it cannot be added afterwards. If the session started with one, it can be replaced or removed at any time before termination, though removal cannot be undone. The control for this is the `budget` field of the beta Update Session request (`POST /anthropic/v1/sessions/{session_id}`): send an object for a new ceiling, send `null` to drop it, or leave `budget` out of the body to retain the current one.